A university telecom coordinator is automating the start and end of term. Shared spaces in the residence halls need their Zoom Phone service plans attached in autumn and taken off again in summer. The Zoom Phone API does this with two calling plan operations under its Common Areas tag.

```
POST   /phone/common_areas/{commonAreaId}/calling_plans          assignCallingPlansToCommonArea
DELETE /phone/common_areas/{commonAreaId}/calling_plans/{type}   unassignCallingPlansFromCommonArea
```

POST assigns calling plans to the common area named by `commonAreaId`. DELETE unassigns a calling plan, and the path picks the plan by its `type`, so the summer script needs both the common area's ID and the plan type. The base URL for both calls is `https://api.zoom.us/v2`. The partner-built Zoom plugin in Anthropic's knowledge-work-plugins repository lists these endpoints in its Phone reference, `skills/rest-api/references/phone.md`.